# How a Claude Code self-hosted runner classifies session endings

Self-hosted environments, in public beta on Team and Enterprise plans, let a team run Claude Code cloud sessions on its own hosts. The process that executes them is the runner, and it gives each session its own child process. Four Prometheus counters on the runner record what happens to those children.

`sessions_started_total` goes up when a child is spawned. When that child exits, exactly one of three other counters goes up. Subtracting the sum of those three from `sessions_started_total` therefore gives the number of session children running at that moment.

**`sessions_completed_total`** covers clean endings, which come in three kinds. The child may exit on its own with code `0`. The session may be archived or deleted while the child is still connected. Or the runner may hand the slot back cleanly, which includes releasing the session at the idle timeout, the retire time or the `--kill-session-after-min` limit, hitting a startup timeout, and noticing a server-side deassign in its poll loop before the child exited.

**`sessions_failed_total`** covers a child that exited on its own with a non-zero code, whether it crashed or its setup failed after spawn. Problems that occur before spawn never reach this counter. A checkout hook failure, git preparation trouble or a token issue shows up only in `session_init_errors_total`.

**`sessions_interrupted_total`** covers a child that the runner terminated for an operational reason, one that is neither a success for the session nor a fault in the runner. A drain is one such reason, as when a Kubernetes rolling restart sends `SIGTERM`. Another is a session that is still on the runner when the `SELF_HOSTED_RUNNER_MAX_LIFETIME_GRACE_MS` grace window following its `--kill-session-after-min` limit has run out.